**`expiresAt` on MCP OAuth vault credentials (Java SDK, beta)**

`expiresAt` sets the expiry time on an MCP OAuth credential kept in a Claude Managed Agents vault, the store for MCP server credentials. In the Anthropic Java SDK, the method takes a `java.time.OffsetDateTime`. It appears on the builder of `BetaManagedAgentsMcpOAuthCreateParams` for new credentials and on the builder of `BetaManagedAgentsMcpOAuthUpdateParams` for updates, with the same argument type in each.

```java
import java.time.OffsetDateTime;

// creating
.expiresAt(OffsetDateTime.parse("2026-04-15T00:00:00Z"))

// updating
.expiresAt(OffsetDateTime.parse("2026-05-15T00:00:00Z"))
```